`GET /v1/denials?last=10` is an endpoint of NVIDIA OpenShell's sandbox-local policy API at `http://policy.local` (v0.1.2).

```
GET /v1/denials?last=10
```

It returns the most recent network/L7 denials seen by the sandbox, newest first, as raw shorthand log lines. Each line holds the timestamp, class, severity, action, host/port, binary and policy name, plus a short reason for denied events. The Policy Advisor guide says to read the lines directly.